The workspace for Enterprise Frontier Safeguards (EFS), a beta feature, should be freshly created on Claude Platform on AWS. That guidance holds even when the organization already runs other workspaces. One existing workspace is excluded outright: the Default Workspace can't use EFS. New workspaces are made on the Workspaces page of the Claude Console, at https://platform.claude.com/settings/workspaces.